**The MCP Inspector version 1 navigation bar**

The navigation bar in version 1 of the MCP Inspector appears once the Model Context Protocol (MCP) server is connected and the status reads Connected. It offers six tabs: Resources, Prompts, Tools, Ping, Sampling and Roots. The inspector is the browser-based testing tool of the Python MCP SDK. This layout describes version 1, and the `mcp dev` command now starts version 2.